**Q: I've set up OAuth for Team Chat in Zoom Rivet. Can I assume every other module authenticates the same way?**

You can't, because in Zoom Rivet the auth model depends on the module. According to the Zoom plugin's rivet-sdk skill, there are three groups. Chatbot uses Client Credentials. Team Chat, Meetings, Phone, Accounts and Users use either User OAuth or S2S OAuth. Video SDK uses JWT auth for the Video SDK API. Your Team Chat experience carries over to Meetings, Phone, Accounts and Users, which share the same two options, but adding the Chatbot or Video SDK module means working with a different auth model.